High accuracy requirements do not change how a Q&A agent on Claude Managed Agents (beta) should be driven. When the work is conversation or a running series of questions and requests, skip three things: a `user.define_outcome` event per answer, additional agents that check the answers, and a client-side loop that re-checks them. The same goes for support and solver agents. All of these cases use ordinary `user.message` events.